**Claude's tools on external pages in Claude Desktop's Browser pane**

The Browser pane, the tabbed browser in Claude Desktop's Code tab, lets Claude read and interact with external pages. Claude uses the same tools there that it uses to verify your app. External pages add two safety checks. First, when auto mode is available for the session, auto mode's safety classifiers review Claude's write actions, such as typing; Claude Code v2.1.345 or later can skip that review in Bypass permissions mode. Second, a permission card can ask you to approve a new site before Claude uses it.